A build engineer is writing a nightly script that continues an earlier Claude Code session, and he would like to refer to that session by the title he gave it. While editing his settings, he also mistypes the name of a hook event.

Claude Code 2.1.101 covers both. The resume command accepts session titles that were set via `/rename` or `--name`:

```
claude -p --resume <name>
```

He replaces `<name>` with the title he chose for the session.

The typo does less damage than it once did. Previously, an unrecognized hook event name in `settings.json` caused the entire file to be ignored. Version 2.1.101 improved settings resilience so that this no longer happens: one hook event name that Claude Code does not recognize does not make it ignore the whole file.